Priya maintains the integration code at a small logistics firm, and she needs to know every field that a Zoom chat request accepts before she signs off on a teammate's pull request. She opens the API reference file in the team-chat skill of the Zoom plugin, a partner-built Claude plugin in Anthropic's knowledge-work-plugins GitHub repository, and finds only two endpoints, a short list of typical needs and a few troubleshooting notes.

That brevity is deliberate. The file opens by saying: "This doc is intentionally lightweight; prefer the official REST reference for the authoritative schema." A schema here means the exact definition of a request and its response. Priya can use the plugin's file, `skills/team-chat/references/api-reference.md`, as a pointer to the right endpoint, and then check the fields in the pull request against Zoom's official REST reference, which is the authority that the file itself names.